After backup models were enabled, a crossword-clue generator in Ruby started storing blanks: it reads the first content block of each non-streaming Claude response and expects text there.

The beta client-side refusal fallback middleware changes the shape of a rescued response. On non-streaming calls it retries every refusal, whether or not the refusal carries a credit token. The returned message begins with one `fallback` block per handover between models, so the generator must skip those blocks to find its text. The message's `usage` is that of the last request only.

If the fallback list runs out, the last refusal comes back unchanged, so the code should still check for `stop_reason: "refusal"`.

PHP differs. That SDK adds a `fallback` block only for a retry that carried a token, and in that case it also fills `usage.iterations`.